On her first morning piloting Claude Desktop for a logistics company, Hannah stares at the sign-in screen of a Windows laptop. She wants the app to use her company's inference provider and cannot see anywhere to enter those settings.

What she needs is the in-app configuration window for third-party inference, which is reached through Developer Mode. On Windows and Linux, the menus are in the application menu ☰ in the top-left of the sign-in screen. On macOS, they are in the menu bar. From there the path has two steps:

1. Choose **Help → Troubleshooting → Enable Developer Mode**.
2. Choose **Developer → Configure Third-Party Inference…**.

Hannah clicks ☰ on her laptop and follows both steps. Her colleague on a Mac follows the same steps from the menu bar.